**To test compaction cheaply, I planned to set the threshold to 10,000 tokens. Fine?**

That value is below the allowed range. Threshold compaction in the Claude Messages API (beta header `compact-2026-01-12`) requires `trigger.value` to be at least 50,000 tokens, so 50,000 is the earliest point at which your test conversation can be summarized:

```python
context_management={
    "edits": [
        {
            "type": "compact_20260112",
            "trigger": {"type": "input_tokens", "value": 50000},
        }
    ]
}
```

The test needs enough input to reach that count. Dropping `trigger` from the `compact_20260112` edit would move the point further out, because the default is 150,000 input tokens.